Agentic and coding work where capability matters most is the reason to run Claude Fable 5.1 above its default. Such work steps up from `high` to `xhigh` or `max`, whereas routine jobs and those sensitive to latency step down to `medium` or `low` after evals show no loss of quality. Thinking and response text share one hard output limit, so a large `max_tokens` is needed at `high` and above. All five levels are values of the effort parameter, passed as `output_config.effort` in a Messages API request.